Elena's export script tries to walk through her organization's token issuers by counting upward, asking for page 1, then page 2, then page 3. She also has no clean way to tell when the script should stop.

The Claude API's List Federation Issuers endpoint does not use page numbers. It paginates with an opaque cursor, a string that is handed back exactly as received. Each response includes `next_page`, and Elena passes that value as the optional `page` query parameter of the following request:

```bash
curl "https://api.anthropic.com/v1/organizations/federation_issuers?page=$NEXT_PAGE" \
    -H 'anthropic-version: 2026-10-21' \
    -H "Authorization: Bearer $TOKEN"
```

When `next_page` is null, no more results remain and the loop ends. `$TOKEN` is an OAuth access token with the `org:admin` scope, as Admin API keys are not accepted.